The `edgartools-sec-data` skill in anthropics/cwc-workshops locates segment and geographic revenue in the financial-statement notes (ASC 280), not in the primary statements, and calls the segment note the place where concentration and regional shifts show up. To reach it, the skill searches the plain text of an `edgartools` filing object for three markers and prints 3,000 characters starting at the first marker it finds.

```python
text = filing.text()
for marker in ["Segment Information", "revenue by geographic", "Disaggregation of Revenue"]:
    idx = text.find(marker)
    if idx != -1:
        print(text[idx : idx + 3000])   # the note's tables follow the heading
        break
```